# Glossary: terms for reducing input tokens on the Claude API

**Dynamic filtering.** A feature of the web fetch tool that stops boilerplate in a fetched page from reaching Claude's context.

**Image resizing.** Bringing vision inputs, such as screenshots, to an appropriate size.

**Tool search with deferred loading.** A way to load a tool's definition only at the moment it is needed.

**Programmatic tool calling.** Claude issues several tool calls from code, and only the filtered result enters the context. Reported results on agentic search benchmarks show 24% fewer input tokens together with a higher score.

These four entries are Claude Platform's input-trimming levers. The remaining terms concern a conversation's accumulated history.

**Automatic compaction.** A Claude API feature with a threshold, which prevents a long agent loop from dragging its full history into each new request. It pays only when a session runs long enough. With Anthropic's issue-triage agent, on an earlier model without preserved thinking, it saved 32% on the long run and little or nothing on the 20-issue run.

**Prune.** In that same test, a short function inside the agent's own code. Whenever one task ended and another began, it replaced each search result longer than 2,000 characters with a one-line extract. The saving was 39% on the long run and little or nothing on the 20-issue run.

**Preserved thinking.** A property of models that include Claude Haiku 5.5, Claude Sonnet 5.5, Claude Opus 5.5 and Claude Fable 5.2. If an application edits an earlier turn on such a model, for instance by shortening a tool result, the thinking blocks that already follow the edit become invalid and the request can receive a 400 error. A prune makes exactly this kind of edit, so it must not be used on these models; server-side compaction takes its place.